**Scheduling tools on demand, with the `tools` array left alone**

A user asks about tomorrow's meetings, and only then does the app decide to offer Claude an MCP connector server's calendar tools. Changing `tools` would invalidate the prompt cache for the whole conversation. In beta on the Messages API (headers `inline-tools-2026-09-15` and one `mcp-client` version), the app lists the server in `mcp_servers` and appends a `role: "system"` message whose content is the block below. It is a `tool_addition` that defines an `mcp_toolset`, the same object used in `tools`, which may also hold `default_config` and `configs`.

```json
{
  "type": "tool_addition",
  "tool": {
    "type": "tool_definition",
    "definition": { "type": "mcp_toolset", "mcp_server_name": "calendar" }
  }
}
```